A wedding-photography marketplace needs to change the second model that its booking agent consults. The developer is unsure whether to send only the changed field or the full configuration.

In Claude Managed Agents (beta), this second model is called the advisor, and the answer depends on the `type` of the `multiagent` block on the retrieved agent.

If the type is `multiagent_20261001`, a partial update is right. She sends only the block's `type` and its `advisor` setting, and the agent keeps the block's other settings.

If the type is `coordinator`, she sends the whole block exactly as retrieved, with the advisor's new model filled in. With this type, each setting that she leaves out takes its default, so a partial update would reset them.

Either way, the agent's model and the advisor's model must be a valid pair after the update, or the API returns a 400 error.